**Automatic reviews in Claude Code Review skip drafts and forks**

Automatic reviews are the ones that Claude Code Review starts without a comment, such as when a GitHub pull request is opened or receives a push. They skip two kinds of pull request: drafts and pull requests from forks. For either kind, someone has to request the review with a comment command, for example by posting `@claude review` as a top-level comment on the pull request.